**`validate_json`**

`validate_json(text)` is a Python helper for code-based grading, used to check JSON that Claude generates during a prompt evaluation. It strips surrounding whitespace from the text and passes the result to `json.loads()` inside a `try` block. A successful parse returns 10, and a `json.JSONDecodeError` returns 0. The function needs the `json` module imported.

```python
import json

def validate_json(text):
    try:
        json.loads(text.strip())
        return 10
    except json.JSONDecodeError:
        return 0
```